Creating the Amazon S3 or Google Cloud Storage bucket and a key, and granting Anthropic access, falls to a cloud admin, who runs a setup file supplied by the Claude Console. Connecting that bucket, attaching any key, and enabling the feature on each workspace are Claude Console tasks for an Organization Admin. Safety Cases go to the company's reviewers afterward. Together these people set up and operate Enterprise Frontier Safeguards, a beta feature on Claude Platform.